**Q: We use Priority Tier for part of our Claude traffic. I assumed the cost API shows everything we pay, but I can't find those charges. Am I filtering wrong?**

Your filters are not the cause. Priority Tier costs use a different billing model and do not appear in the cost endpoints of the Usage & Cost Admin API. Changing the date range, regrouping by `workspace_id` or `description`, or fetching more pages of `cost_report` will not bring them in. For an organization on Priority Tier, a total computed from `cost_report` leaves those costs out, so account for them separately. If you pass such a report to finance or use it for chargeback between teams, state that Priority Tier costs are excluded.